If you run an Anthropic-hosted deployment of Claude in Microsoft Foundry and want to attribute requests to end customers, the user profiles have to be created on a different platform. An organization on the Claude API is where they are made. Foundry itself can't be used for this step, because it doesn't offer the user profile endpoints at `/v1/user_profiles`.